Turning thinking off entirely isn't the way to get the fewest output tokens in a computer use loop on Claude Sonnet 4.6 or Claude Opus 4.6. Mistakes lead to retries, and retries consume tokens. With the `computer_20251124` tool (beta header required), Anthropic's internal benchmarking points to a setting that makes fewer mistakes and so spends fewer output tokens than disabled thinking: `effort` set to `low`, which suits cost-sensitive loops.